For a birdwatching app, the species-matching code sits on GitHub, but the sample sightings spreadsheet lives outside the repository and the bug reports sit in a separate tracker. The developer has been committing the spreadsheet temporarily and pasting tickets into prompts.

Claude Managed Agents, in beta under the `managed-agents-2026-04-01` header, covers both gaps. Files can be mounted in the session sandbox alongside the GitHub repositories, so the spreadsheet reaches the agent without being added to version control. For outside services, the MCP connector connects more MCP servers beyond GitHub's, and each one gives the agent additional tools. If the tracker offers an MCP server, that is the route for it. With a `limited` environment, that server's host must be in `allowed_hosts`, or `allow_mcp_servers` must be `true`; otherwise session creation fails with a 400 error.